**Q: Beyond daily symptom tracking, what is Juno ultimately trying to do?**

Its larger goal is diagnosis. Juno is an AI health assistant, with voice and text agents running on Claude, that turns daily conversations and a person's medical history into symptom patterns and doctor-ready summaries. In Anthropic's case study on the company, co-founder and CEO Marshall Gould explained the focus: "The one thing every person with a chronic illness has in common is that they were once undiagnosed." Juno wants to shorten the path to a diagnosis by structuring a long medical history, lab results and daily conversation into something a doctor can read in a page.